**Self-test: four cost traps in Claude API agents, with answers**

**1. A billing assistant's 40-page manual is moved from the prompt into a lookup tool. Is each task now cheaper?**
Not necessarily. Once content is deferred, the model may spend extra discovery turns fetching what it previously read inline. Only an eval settles the question. On the workload in Anthropic's cookbook, wrapping the manual in a tool matched the cost of the explicit-breakpoint caching configuration and gave up accuracy.

**2. A parent agent with a warm prompt cache delegates a log search to a subagent, a nested agent loop. Does the subagent read from the parent's cache?**
No. A subagent starts with a fresh prefix and shares no cache with its parent. That cost belongs in the comparison before the step is delegated.

**3. A developer gives compaction, the server-side summarize-and-continue edit, a custom `instructions` string that says only "Keep summaries brief." What goes wrong?**
The string replaces the default summarization prompt; it is not added to it. Nothing now asks for the task-critical state that the default would have kept, so the custom text must request that state itself.

**4. A harness shortens old tool results slightly on every turn, on a model that does not run the preserved-thinking check. What is the cost problem?**
Every turn becomes a new prompt cache miss. On such models, client-side pruning works when it happens at natural phase boundaries and the message array stays byte-identical between prunes, so each prune costs one cold miss. This answer does not carry over to models that run the check, which compares the conversation as sent: there, rewriting earlier turns invalidates all later thinking blocks.